Tooltips for a model picker in a note-taking app were drafted by copy and paste, so every entry reads "always thinks first, knows events to the same date". A developer is asked to make them accurate before launch.

Both claims need adjusting per model. Adaptive thinking lets a Claude model decide how much to think. It is listed as "Adaptive (always on)" for Claude Fable 5.2, Claude Opus 5.6, Claude Opus 5.5 and Claude Sonnet 5.6. Claude Haiku 5.5 is listed simply as "Adaptive", without the "always on" qualifier, so its tooltip should drop that phrase.

The dates split as well. The reliable knowledge cutoff, through which a model's knowledge is most extensive and reliable, is June 2026 for Claude Haiku 5.5 and Claude Fable 5.2, and October 2026 for Claude Sonnet 5.6.